**Q: I've been burned by agent runs that kept spending. What keeps the knowledge-wiki build from blowing through my money?**

The knowledge-wiki quickstart in anthropics/claude-quickstarts has two guards, both tied to `BUDGET_USD`, and they apply to every corpus tier.

The first comes before the build. In the cell that creates the agents, the notebook prints its own list-price estimate for the corpus you chose, and it stops if that estimate is over `BUDGET_USD`.

The second operates during the build. The Managed Agents session that runs the build carries the same budget as a cap, and the platform stops new work when the cap is reached. The cap is not exact to the cent: it holds to within one model request per working agent.